`sim_report.md` is the simulation chapter of the report produced by the Clinical Trial Forecast skill, a skill in the anthropics/life-sciences repository that returns a probability of success, a cited report and the simulation model behind the number. The skill's simulation brief lists this file among the required deliverables and sets its order as "plain language first, numbers second, code last".